**Does the roll-forward schedule in anthropics/financial-services give FX translation its own line, separate from reclasses?**

Yes. The roll-forward skill in Anthropic's anthropics/financial-services repository defines six activity lines between the opening and closing balances, and FX translation is one of them:

```
Beginning balance (per prior-period close)      X
  + Additions / new activity                    A
  + Accruals booked this period                 B
  − Reversals of prior accruals                (C)
  − Payments / settlements                     (D)
  ± Reclasses / adjustments                     E
  ± FX translation                              F
Ending balance (per GL at period end)           Y
```

Additions and this period's accruals are added, while reversals of prior accruals and payments or settlements are subtracted. Reclasses or adjustments and FX translation can each go in either direction. GL means general ledger.